`docker compose ls -a` reveals whether other Compose projects came from the deployment directory of a departing Claude Enterprise MCP tunnel install. The basic command stops the tunnel client and removes the containers. For each extra project from that directory, repeat it with `-p <name>` after both uses of `docker compose`.

```bash
docker compose stop tunnel-client && docker compose down
docker compose -p <name> stop tunnel-client && docker compose -p <name> down
```

Also remove any daily renewal of this install from the host's schedule.